"Prompting Claude Haiku 5.5" is a guide from Anthropic devoted to one model, `claude-haiku-5-5`. It describes the behavioral differences of Claude Haiku 5.5 and the prompting patterns that are specific to it. Its subject is how to write prompts for the model. Code changes involved in moving to Claude Haiku 5.5 are handled separately, in the migration guide for that model.